Attaching a terminal to a Claude Code background session made no difference to certain setup commands in versions v2.1.208 through v2.1.212, which rejected them either way. Release v2.1.213 tied the outcome to attachment. An attached session could run them, and only an unattended one was turned down, with advice to attach and try the command again. The actions covered were MCP authentication, the settings list of `/mcp`, and `/install-github-app`.